**Letting an MCP server push messages into a Claude Code session**

When an MCP (Model Context Protocol) server needs to send messages into a session on its own initiative, the Claude Code feature for that is channels, turned on with the `--channels` flag. It shipped on March 19, 2026 in release 2.1.80 as a research preview. One day later, release 2.1.81 added a permission relay, so that channel servers declaring the permission capability could forward tool approval prompts to a user's phone.